**What's in the JWT header when Anthropic sends my token endpoint a grant for a managed agent?**

A decoded header for a Claude Managed Agents workload authorization grant, the short-lived JWT that identifies an agent and its organization (beta, available by request), looks like this:

```json
{
  "alg": "ES256",
  "typ": "oauth-wag+jwt",
  "kid": "key-..."
}
```

Each field feeds a check. `kid` identifies the issuer's key that you verify the signature with. `alg` must equal that key's `alg`, currently `ES256`, and you never accept `none` or an HMAC algorithm. `typ` must be `oauth-wag+jwt`. The `kid` value above is abbreviated.